**Questions and answers on scope, events and naming in Zoom's Meeting SDK for Electron**

These answers reflect the Meeting SDK Electron preflight runbook in the partner-built Zoom plugin, a Claude plugin kept in Anthropic's knowledge-work-plugins repository.

*What does a developer confirm first?*
The integration surface. The app has to be a Meeting SDK embed path for Electron. An integration that uses only a REST `join_url` does not pass that check.

*Does Electron need more checking than other platforms?*
The runbook classes Electron, Web and React Native as wrapper platforms and says that they require extra runtime and bridge checks.

*How should an app treat state changes during a meeting?*
Meeting and session state changes are to be correlated with the participant's identity and role. Two kinds of transition are singled out for explicit handling: reconnects and the waiting room.

*Why should handlers be idempotent?*
An idempotent handler has the same effect whether it runs once or repeatedly. The runbook asks for this property in callback, promise and event handlers in order to avoid duplicate actions.

*Events seem to fire unpredictably. What is the likely cause?*
The runbook's fast decision tree, a short list that maps symptoms to causes, traces random event behavior to listeners. They may have been attached multiple times, or they may have been detached too early.

*Can SDK and API names be assumed to stay the same?*
No. The runbook cautions that SDK/API names can drift by version, and it directs developers to validate current names against the docs or the repository's raw-docs before release.